Participant coverage in Zoom RTMS, Zoom's media streaming flow, varies by product. For Meetings and for Video SDK sessions it extends to all participants. Webinars are the exception: panelists have full streams, and attendees may not. This comparison comes from the RTMS lifecycle document in the Zoom plugin for Claude, found in the anthropics/knowledge-work-plugins repository on GitHub.